A custom subagent in Claude Code normally gets `CLAUDE.md` just as the main conversation does. When one ignores those instructions anyway, there are two paths. If its definition doesn't opt out of loading the file, move the critical instructions into the agent file body, since that text serves as the agent's system prompt. If the definition does opt out, delete the field responsible, which is `omitClaudeMd`.